A prompt prefix that changes between requests, or caching that never engaged, are the two things to look for when a Claude API agent loop reads little from the cache. In such a loop, cache reads should make up the majority of input tokens. The warning sign appears in the response's `usage`: `input_tokens` plus `cache_creation_input_tokens` is large in comparison with `cache_read_input_tokens`.